**Where to write "report at most five Nits"**

To limit minor comments or to stop findings on certain paths, write the instruction in the root `REVIEW.md` or in a file beside it that `REVIEW.md` includes, on a protected default branch. Placing it inside a skill has no effect, since Code Review in Claude Code won't treat skill text as grounds for excluding a finding or capping Nit-level comments. This layout keeps the cap outside the skill:

```markdown
Report at most five Nits per review.

@.claude/skills/api-review/SKILL.md
```